# The skill directory in Agent Skills

A skill, in the Agent Skills open format, is a directory. The one file it must contain is `SKILL.md`, which holds the skill's metadata and its instructions. Three subdirectories are optional: `scripts/` for executable code, `references/` for documentation, and `assets/` for templates and resources. Authors may add any other files or directories as well.

```
skill-name/
├── SKILL.md          # Required: metadata + instructions
├── scripts/          # Optional: executable code
├── references/       # Optional: documentation
├── assets/           # Optional: templates, resources
└── ...               # Any additional files or directories
```